**Text editor tool, Claude API. Command routing done. What hardening comes next?**

Once your function dispatches the `view`, `str_replace`, `create` and `insert` commands of `str_replace_based_edit_tool` (type `text_editor_20250728` for Claude 4 and later models), add four measures:

- Validate file paths to prevent directory traversal, meaning paths that escape the directory you intended.
- Create backups before making changes.
- Handle errors gracefully. A missing file, for example, goes back to Claude as a `tool_result` with `"content": "Error: File not found"` and `"is_error": true`.
- Implement permissions checks.

These fall to your application because the tool has access to your local filesystem and your code performs every file operation.